A digital team whose website can reason needs a place to steer that intelligence, see how it acts under different circumstances, and adjust priorities as time goes on. Netomi President Justin Wexler says that for brands using Netomi's ADX Studio (ADX stands for Agentic Digital Experience), teams do this work in an interface powered by Claude. That interface is called Cortex.